**Internal clients depend on your OAuth metadata**

Clients inside your network may sign in by reading the authorization server's metadata or the MCP server's protected-resource document. To connect Claude Enterprise through an MCP tunnel while leaving both untouched, store the URLs on the connector with Tunnel OAuth configuration. The same method fits when you can't edit both documents, when you'd rather keep tunnel hostnames out of them, or when the server, like Keycloak, attaches its own issuer to the post-sign-in redirect. Plan for already connected members to reconnect, because the method requires a new connector.